An `agent.thread_message_received` event carries the first input that a dynamic workflow gave one of its threads. In Claude Managed Agents (beta), a dynamic workflow is an agent-written plan for a run, and a thread is a context-isolated event stream with its own conversation history. The event is found on the stream belonging to that particular thread, so a run with five threads has five streams to check. Reading it costs no paid turn. It shows what the thread was told at the outset, not the workflow as a whole.